**Newbie here. The inclusion proof call for Anthropic's Access Transparency log wants a "leaf index." Do I have to count events myself to work that out?**

No counting is needed. A leaf index is simply an event's position in your organization's transparency log (beta), and the Compliance API's Activity Feed hands it to you: each served event carries a `transparency_log_leaf_index` value. Copy that number into the `leaf_index` parameter of `GET /v1/compliance/transparency_log/inclusion`.

If an event arrived with `transparency_log_leaf_index` equal to 41, you send `leaf_index=41`. Keep in mind that the endpoint has no lookup by activity ID, so the index is the only way to name an event to it. That is never an obstacle, because the index travels with the event and you hold it as soon as you hold the event.